When MCP skills are off for someone running Claude Code through a cloud provider, the person who can change that is their administrator. The skills start disabled in this setup and stay disabled until the administrator enables them. That decision also takes the place of the compliance-setting limits, such as the HIPAA and zero data retention limits, that apply to other ways of signing in. This arrangement holds for cloud providers such as Amazon Bedrock.